Claude Platform on AWS and Claude Models on Google Cloud (Anthropic managed) are both covered surfaces for Access Transparency, so human views of their covered content by Anthropic personnel generate `anthropic_access` events. In each case the events are found in the Compliance API. For Claude Platform on AWS, that means AWS CloudTrail is not where they appear. For Claude Models on Google Cloud (Anthropic managed), you read the Compliance API events with Google Cloud credentials.